**Replacing a hand-written summarizer**

Tomás maintains a Python tutoring agent. Whenever a lesson runs long, his own code flattens the messages into a transcript, asks for a summary and swaps it in. He would like to delete that code.

The Claude API does this natively through compaction, the `compact_20260112` context edit, enabled with the beta flag `compact-2026-01-12`. He sets a trigger, a token threshold of at least 50K. When context crosses it, a model-generated summary replaces the older conversation and context size drops sharply. The agent carries on with a lean window instead of one that grows every turn.

The summary arrives as a typed compaction content block, and the API handles tool-use pairing across the summary boundary. Tomás serializes the block back into the conversation:

```python
{"type": "compaction", "content": block.content}
```

On the next request, the API drops everything before that block. Exact wording from the earlier turns may not survive.